**`--plugin-dir` pointed at a marketplace root**

`claude --plugin-dir` doesn't read `marketplace.json`. If you point the flag at the root of a marketplace, which is a catalog that Claude Code installs plugins from, the plugins under `plugins/` don't load and no error appears. Before v2.1.281, Claude Code loaded a marketplace root as one empty plugin named after that directory. Point the flag at the plugin directory instead:

```shell
claude --plugin-dir ./my-marketplace/plugins/my-plugin
```